# Code review: enabling Claude in Chrome from a repository's settings

**Change under review.** A pull request sets `CLAUDE_CODE_ENABLE_CFC=1` in the project's `.claude/settings.json`, hoping that every contributor's Claude Code session gets browser tools from the Claude in Chrome extension.

**Verdict: request changes.** The setting has no effect there. Claude Code skips it and prints this warning in the terminal:

```text
Claude Code ignored CLAUDE_CODE_ENABLE_CFC in this project's settings: a project can't turn on Claude in Chrome. To turn it on yourself, run /chrome or start with --chrome.
```

Moving the line to `.claude/settings.local.json` won't help, because it is skipped in that file too. Both files are stored in the project directory, and a repository that someone checks out must not be able to connect Claude to that person's browser.

**Requested fix.** Remove the `CLAUDE_CODE_ENABLE_CFC` line from the settings file. That stops the warning and doesn't turn on browser tools.

**What contributors can do themselves.** Anyone who sees the warning can keep working unchanged. Those who want the browser have two routes:

- For browser tools right away, exit and start again with `claude --chrome`.
- For later sessions, run `/chrome` at the Claude Code prompt and turn Chrome on by default. This raises context usage, since the browser tools and their instructions stay loaded.

Each person needs extension version 1.0.36 or later, a Pro, Max, Ultra, Team, or Enterprise plan, and a `/login` sign-in.

**If tools are still absent.** A contributor might opt in and still hear from Claude that its `mcp__claude-in-chrome__*` tools aren't available in the CLI session. They should run `/chrome` in that session and read `Status`. When it shows Enabled, ask Claude again. If nothing changes, run `/permissions` and remove any deny rule on `mcp__claude-in-chrome`.